# Questions and answers: Claude in Excel, PowerPoint, and Word

**What can Claude do across several open Excel and PowerPoint files?**
Through Claude for Excel and Claude for PowerPoint, Anthropic's add-ins for those applications, Claude can pass context among multiple files within one continuous conversation. That includes reading cell values, writing formulas, merging data sets, editing slides, and carrying the user's conversation from one open file to another.

**What would that look like in a finance job?**
Anthropic offers an illustration. A financial analyst draws comparable company financials from an open workbook and other data sources, then builds a trading comps table in Excel. The valuation summary goes into the pitch deck, and the analyst drafts the email to the MD (managing director). No tab switching is needed, and the dataset does not have to be explained again at each step. In Anthropic's view, reducing back-and-forth across tools is the crux of reaching a finished deliverable faster.

**Does Claude appear in Excel in any other form?**
Yes. Anthropic states that Claude powers Agent Mode natively inside Excel. Microsoft 365 Copilot customers can use it to build, edit, and analyze workbooks side by side with Copilot.

**Is there a Claude product for Word?**
Anthropic added an update to its article "Advancing Claude for Excel and PowerPoint," dated April 10, 2026, saying that Claude for Word was available as a beta. The plans named in that update were Team and Enterprise.